**Q: fto-triage in ip-legal: which kinds of patents does it cover?**

It analyzes utility patents only. The `fto-triage` (freedom-to-operate triage) skill in the ip-legal plugin of Anthropic's claude-for-legal repository tells Claude to flag any patent on the radar with a `D`, `RE` or `PP` prefix and route it out rather than build a claim chart, the element-by-element comparison of a product with a patent claim.

The prefixes stand for design (`D`), reissue (`RE`) and plant (`PP`) patents. Plant patents are out of scope and go to plant-patent counsel. Design patents go to the `infringement-triage` design patent branch and to design patent counsel. For reissues, the skill adds that they are treated as utility patents with extra flags for §252 intervening rights and the recapture rule.